**There seem to be two S&P offerings, a "deterministic" one and an "adaptive" one. I figured it's either-or, and a team has to pick just one. Correct?**

That isn't the case. S&P - Deterministic Retrieval, the Kensho-built plugin in the Claude marketplace, can be used alongside S&P Global - Adaptive Retrieval. The pairing is meant for teams that need both structured and flexible data access. Deterministic Retrieval supplies the structured side: it reaches S&P Global data through an API, using defined parameters and structured queries, for systems that know exactly what they need.